**My base image has no Node. The Claude Code dev container feature is guaranteed to install it on any Linux distribution, correct?**

No, there is no such guarantee. The `claude-code` Dev Container Feature in anthropics/devcontainer-features can attempt to install Node.js automatically, but its README describes that attempt as best-effort. The distributions it names as working are Debian/Ubuntu, Alpine, Fedora, RHEL and CentOS. When the feature does auto-install, it uses a compatible long-term support (LTS) version, Node.js 18.x. If you would rather not rely on that attempt, the other documented routes are a base image that already includes Node.js or the Node.js feature added to `devcontainer.json`.